Before shutting down each old private-server connection, an admin for a language-learning app takes a screenshot of its row in the Claude Console and drops it into a shared folder. He assumes the entry will vanish and wants a way to recall later which connections the lesson-planning agent once had.

Those connections are MCP tunnels, which route traffic to MCP servers in a private network and are in research preview on Claude Platform. The screenshots aren't needed just to see the entries again, because archived tunnels remain visible on the MCP tunnels page.

To find one, he goes to `platform.claude.com/workspaces/default/resources/mcp-tunnels`, picks the workspace that holds the tunnel in the sidebar, and filters the list by **Archived** or **All**. Seeing the row doesn't mean the tunnel works: archiving is permanent, and an archived tunnel accepts no connections.